**One client, two base URLs**

A single application might send Messages API calls and also reach `/v1/user_profiles`, `/v1/organizations/` or `/v1/compliance/`. On Claude Models on Google Cloud (Anthropic managed), those last three groups are served from a base URL that omits the workspace. The latest version of the beta SDK client picks between it and the workspace URL for each request, provided you haven't set the base URL yourself. The workspace-free form ends in `claudeOrganization/invoke`:

```text
https://claude.googleapis.com/v1/projects/{project}/locations/global/claudeOrganization/invoke
```